Adspirer Search Ads, a paid search agent listed on the Claude marketplace, covers a different set of campaign types on each of its two platforms. On Google Ads it covers three: Search, Shopping and Performance Max. On Microsoft Advertising, also known as Bing Ads, it covers two: search and shopping campaigns.